**Q: What happens between my MCP client sending a URL as its `client_id` and the authorization server deciding whether to accept it?**

In the Client ID Metadata Documents flow of MCP authorization (version 2026-07-28), the client begins with an authorization request that carries its metadata URL and a redirect address:

```
client_id=https://app.example.com/oauth/client-metadata.json
redirect_uri=http://localhost:3000/callback
```

The authorization server prompts the user and authenticates them. It then detects that the `client_id` is URL-formatted and retrieves the JSON document with a GET request to that URL. Validation follows: the document's `client_id` has to match the URL, the `redirect_uri` has to be in the allowed list, and the structure has to be valid. Optionally, the server also checks that a trust policy allows the domain.